**Q: We prototype against the Claude API and deploy on a cloud platform. How does auth work for Resumable Messages in each place?**

On the Claude API, you can sign in interactively with the CLI, and requests take their access token from that sign-in. That is one option, and other credentials work too. On a cloud platform, authenticate with that platform's own credentials.

Before deploying, learn your platform's rules for Resumable Messages, because some of them prevent a lost resumption token (the value that continues a paused turn) or a higher cost. These checks apply whether you resume manually or let the SDK do it. The feature is in beta on Amazon Bedrock, Claude Platform on AWS, Claude Models on Google Cloud and Microsoft Foundry. On Amazon Bedrock it isn't available in AWS GovCloud, and `bedrock-runtime` supports it through InvokeModel only, not Converse.